# One condition, several wordings: an oversized prompt in Claude Code

Claude Code groups some runtime failures as request errors, meaning that the problem lies in the content of what is being sent. The API returns most of them after rejecting a request. Claude Code raises a few itself, locally, before anything is sent.

`Prompt is too long` belongs to this group. It appears when the conversation and its attached files together exceed the model's context window. The text on screen depends on where you read it and on which service answered.

**Interactive sessions** display:

```text
Context limit reached · /compact or /clear to continue
```

`/compact` summarizes earlier turns, and `/clear` starts fresh. With `DISABLE_COMPACT` set, the line offers `/clear` alone.

**`-p` output and the transcript** keep the words `Prompt is too long`.

**Amazon Bedrock** phrases the rejection as `Input is too long for requested model.` Claude Code gives it the same handling as `Prompt is too long`. That recognition arrived in v2.1.217. Earlier versions never started auto-compact, the automatic summarizing of the conversation, on the Bedrock wording, and a manual `/compact` failed with the same error.

**A Claude apps gateway** returns the token `capability_rejected: prompt_too_long` when a cloud upstream rejects the request in that provider's own error shape. Claude Code reads the token as equivalent to `Prompt is too long`. Versions before v2.1.228 did not recognize it, so auto-compact did not trigger.

A developer who sees `Context limit reached` in a terminal and a colleague who finds `Prompt is too long` in a script's `-p` output have therefore hit the same condition.